**All 10 workers are occupied on my self-hosted Claude Managed Agents Docker Compose stack. How do I get one back for the session that's waiting?**

Archive the sessions that you aren't using. Each worker runs one session's sandbox container at a time, so first print the session ID behind each container from your Compose terminal:

```bash
docker ps --filter label=cma-server.sandbox --format '{{.Label "cma-server.session"}}'
```

Your waiting session won't appear, since it has no container yet. In the terminal where the `ant` CLI points at your server, leave the chat with Ctrl+C and archive each listed session that you don't need. Then reconnect, with `SESSION_ID` holding the waiting session's ID:

```bash
ant beta:sessions archive --session-id <session-id>
ant beta:sessions connect "$SESSION_ID"
```

The stalled tool call finishes when a worker takes its session.